**How the morning-plant-pulse skill represents what it does not know**

In the Claude for Manufacturing plugin, the morning-plant-pulse skill builds its Operations page from files written by the engine `pulse_compute.py`. Two of them set the rules for uncertain data.

The first is `figures.csv`, which holds one row per number under the columns `id, figure, value, unit, period, source, filter`. When a value could not be computed, it reads `not computable`; the engine never writes 0 in its place. The page's prose and all of its tables quote this file, and the skill counts any number on the page that lacks a row as a defect.

The second is `pulse_model.json`, the structure the page is built from. Its keys are `context`, `freshness`, `normalizations`, `today`, `periods`, `downtime`, `data_problems`, `exceptions`, `lockout`, `diagnoses`, `week_over_week` and `checks`. Each assumption in `context` must appear in the freshness banner or the run notes. Week-over-week figures carry the label "from this run's exports, not stored history" unless stored records were read.

Under `freshness`, a gap in the data takes the banner's first row. A day on which the MES (manufacturing execution system) output shows fewer shifts than most days is a gap as well, not a complete plant day. `future_timestamps` makes the affected source's dates untrusted. Under `normalizations`, which records matched spellings, `approved` rules are applied as they stand and never proposed again; the rest are "proposed, awaiting approval", and their rows are provisional.

Under `today`, a part's `status` serves as its label: `comparable`, `not comparable, unit conflict` (which gets no variance), `held out` or `no output recorded`. A null component of OEE (overall equipment effectiveness: availability, performance, quality) is shown as not computable with its `why_not`, never as 1.0. Where a part's output for a day is an unresolved duplicate, that day stays out of the part's day, week (Monday to Sunday to date) and month (1st to the day) totals.